Two partners own a small furniture workshop. One wants to connect their accounting and customer records to Claude so that month-end goes faster. The other asks a plain question first: will their sales figures and customer lists end up teaching the AI?

For the Claude Small Business plugin, a bundle of task skills and the connectors that read a business's tools, the answer is no. Anthropic doesn't train Claude on the business data used with the plugin. The permissions the partners have already set in their tools also continue to apply.

The partner who wants the details can read the full policy in Anthropic's Trust Center. To go ahead, they need a Pro, Max, Ultra, Team or Enterprise plan, and they add the plugin through Customize, Plugins, Discover, Small Business and Add, in Claude on the web or the desktop app.